**Q: Our brand voice is already saved in my local settings file. Am I right that the marketing plugin's draft-content skill picks it up without my pasting it in?**

A: Yes. The draft-content skill in Anthropic's anthropics/knowledge-work-plugins repository tells Claude to apply a brand voice configured in your local settings file automatically, and to inform you that those settings are being applied. When no brand voice is configured, Claude is instructed to ask: "Do you have brand voice guidelines you'd like me to follow? If not, I'll use a neutral professional tone." Whether the tone is one you specified or that default, the skill tells Claude to apply it consistently throughout the draft.